`null` is the value that unbinds a default shortcut in Claude Code's keybindings file, `~/.claude/keybindings.json`. It takes the place of the action name for a keystroke, inside a block for the relevant context (the part of the app where the bindings apply). This file unbinds Ctrl+S in `Chat`, the main chat input area:

```json
{
  "bindings": [
    {
      "context": "Chat",
      "bindings": {
        "ctrl+s": null
      }
    }
  ]
}
```

Chords, which are space-separated sequences of keystrokes, can be unbound with `null` too.